Missed `external_key` events in Claude API organization webhooks (beta) have several known causes. `external_key.failed` might not come when no request uses the customer-managed encryption key, since Anthropic sees a refusal only through use. `external_key.recovered` might not come when the key goes unused for about a day after the last refusal, because Anthropic stops waiting for a success. An outage or timeout at your key management service isn't a refusal, so both events might be absent. If keys at several organizations start failing at about the same time, the emails to key managers might be absent along with both events.